A consultant inherits a client's Claude Office add-in rollout along with the laptop on which it was done. He needs two answers: which manifest file was deployed, and who was given the add-in.

If the earlier admin finished the `/claude-for-msft-365-install:setup` wizard, both should be in its setup log at `~/Desktop/claude-for-msft-365-install-setup.md`. As its final action, after the deployment in the Microsoft 365 Admin Center, the wizard tells Claude to append the final manifest path and the assignment scope to that log. The scope is the audience chosen on the Users screen, such as **Entire organization**, **Specific users/groups** or **Just me**.

Each run starts its own `## Run — <timestamp>` heading in the log, so he looks at the end of the latest one. The wizard also tells Claude to read an existing log first, which lets a later run resume and skip completed steps.